An accounts payable specialist has blocked out Friday to package his team's invoice routine for Claude Cowork. A colleague mentions that something similar may already exist at the company, but neither of them knows where to look.

What he plans to build is a plugin, a packaged set of skills built around a job. Before building one, he should check the Directory, which is at Customize → Plugins in Cowork. His organization's admin may have already published plugins for the organization, and one of them might cover the invoice work.

If he finds a close match, he can install it and customize it, since any installed plugin can be shaped to a team. If the workflow fits no existing plugin, he can build his own by working with Cowork.